Kenji follows software companies and wants a filter for businesses that are expanding fast and getting more profitable as they do. The growth screen in the idea-generation skill, from Anthropic's anthropics/financial-services repository, gives Claude six criteria. Revenue growth should be above 15% year over year, and earnings growth above 20% year over year. Revenue should be accelerating, which means the growth rate itself is increasing. Margins should be expanding, and return on invested capital should be above 15%. The last criterion is strong net retention, the share of revenue kept and expanded from existing customers, with a threshold above 110% for SaaS (software as a service) companies. That 110% figure is stated for SaaS only, which fits Kenji's coverage. The skill treats whatever passes as a candidate that still needs fundamental work.